**Fallback credit retries need a recovery path**

A fallback credit retry on the Claude API is a retry that uses a credit token. Acceptance of the token is not guaranteed, because the API can reject it. An application that makes these retries therefore needs a plan for the rejected case. Claude Platform's plan, shown in "Recovering from a rejected fallback credit retry," steps down through simpler retries and avoids running server tools twice along the way.